**How did Pacific Community Ventures compare AI providers for AIKKA, and what did it see?**

While building AIKKA, its voice survey tool, Pacific Community Ventures ran the same voice transcripts through several providers and watched how each categorized, or "coded," the responses. Chief Data Officer Sachi Shenoy said: "When we compared across providers for the level of nuance and the accuracy of the coding, Claude always won out." According to the Claude case study, the gap appeared on mixed answers, such as a worker who was upbeat about some things and unsure about others. Other providers averaged these out to positive, while Claude held onto the contradictions. Shenoy illustrated this with a label like "tepid positivity mixed with uncertainty." The lender went on to run AIKKA on Claude Opus.